**After registering a custom GitHub App for Claude Code GitHub Actions**

A custom GitHub App that serves as the identity for the Claude Code GitHub Action in a cloud provider setup needs three follow-up actions once it is registered. Generate a private key and keep the `.pem` file that downloads. Note the App ID shown on the app's settings page. Install the app on the repository where the action runs. The ID and the key then become two repository secrets, `APP_ID` and `APP_PRIVATE_KEY`, which are added along with the secrets for the cloud provider.